Logging an advisor's guidance from a Claude Managed Agents (beta) session works only with some advisor models. An advisor is the model that the primary thread asks for strategic help during a turn, and each one follows the same policy that it has with the Messages API advisor tool. Those with plaintext results send text that the client can read; `claude-opus-4-8` is one, valid only when the agent's own model is `claude-opus-4-8` or below. With the others, the agent still gets the complete advice on the server, but the client sees only `[{"type": "redacted"}]`, whichever surface it reads from.